**Commit freely, refuse pushes, and know the limit**

A setup where Claude Code runs npm scripts and makes commits with no prompt, but turns down pushes, takes three Bash permission rules in a settings file. The refusal depends on how the command starts. `git -C . push` also pushes, yet it doesn't open with the words `git push`, so the deny entry misses it. The rules are `Bash(npm run *)` and `Bash(git commit *)` under `allow`, and `Bash(git push *)` under `deny`.

```json
{"permissions": {"allow": ["Bash(npm run *)", "Bash(git commit *)"], "deny": ["Bash(git push *)"]}}
```